**Which Salesforce MCP URL includes `sandbox`**

An admin may see a Claude Desktop `salesforce` MCP server entry with the URL `https://api.salesforce.com/platform/mcp/v1/sandbox/platform/headless` and an authorization server such as `["https://test.salesforce.com"]`. Those values go with a Consumer Key from an agent registered in the same org, where the Salesforce MCP server has also been activated. The authorization server in this configuration is that org's login URL. Together these settings are the configuration for a Salesforce sandbox org.